Omar, a DevOps engineer, saved his merge instructions as a custom slash command in Claude Code, meaning a `.md` file in `.claude/commands`. The branch name is written directly into the text, so he edits the file before every run, and once he forgot and targeted the wrong branch.

The `$ARGUMENTS` placeholder removes the editing. A custom command can reference `$ARGUMENTS`, and Claude Code replaces it with whatever arguments are passed to the command. Omar's branches live in Git worktrees, separate full copies of the project, under `.trees`. He rewrites `merge_worktree.md`:

```
Merge the $ARGUMENTS worktree in .trees/$ARGUMENTS.
Use commands such as "git status" to list merge conflicts.
```

When he passes `feature_a` to the command, the prompt refers to the `feature_a` worktree at `.trees/feature_a`. A different argument points the same file at a different worktree.